Keeping Claude aligned with a team's standards, efficient with context, and consistent is the aim of a full workflow built on skills, the written guidance that Claude Code picks up for matching requests. Learners can reach such a workflow starting from their very first SKILL.md file by taking the Claude Academy course "Introduction to agent skills".